**Q: Not on Claude Code. Which folder does the MCP Apps skill go in for other agents?**

After cloning `https://github.com/modelcontextprotocol/ext-apps.git`, copy `ext-apps/plugins/mcp-apps/skills/create-mcp-app` into your agent's skills directory:

| Agent | macOS/Linux | Windows |
| - | - | - |
| VS Code, GitHub Copilot | `~/.copilot/skills/` | `%USERPROFILE%\.copilot\skills\` |
| Gemini CLI | `~/.gemini/skills/` | `%USERPROFILE%\.gemini\skills\` |
| Cline | `~/.cline/skills/` | `%USERPROFILE%\.cline\skills\` |
| Goose | `~/.config/goose/skills/` | `%USERPROFILE%\.config\goose\skills\` |
| Codex | `~/.codex/skills/` | `%USERPROFILE%\.codex\skills\` |
| Cursor | `~/.cursor/skills/` | `%USERPROFILE%\.cursor\skills\` |

The `create-mcp-app` skill teaches the agent to scaffold MCP Apps, which are interactive UI applications for the Model Context Protocol. This list is not comprehensive. Other agents may support skills in different locations, so check your agent's documentation.